**When structured output doesn't fit the shape you asked for**

Hannah automates warehouse restocking. Claude returns orders in a fixed structure and calls a tool that places them. Now and then a reply is malformed, and she has written code that patches the missing fields and places the order anyway.

The beta Claude Messages API (POST `/v1/messages`) flags this case. A response with `stop_reason: "schema_enforcement_failed"` means the model's output didn't match the schema of the request's output format or strict tool. The correct handling is to discard the response and not run its tool calls.

```json
"stop_reason": "schema_enforcement_failed"
```

Hannah should check `stop_reason` before her tool dispatcher sees anything. When this value appears, she skips the repair step, drops the whole response, and places no order from it. The value that simply reports that the model called one or more tools is `"tool_use"`.